Two people who each administer a Claude Console organization want opposite things. Rafael, at a marketing agency, would like his copywriters to stop sending thumbs up / thumbs down ratings to Anthropic. Ingrid, who leads a university robotics lab, wants her researchers to be able to send them.

One control in Claude Console serves both goals: the feedback switch, which an Admin uses to manage whether organization members can submit that feedback to Anthropic. Each of them opens the Data retention page at platform.claude.com/settings/privacy and finds Usage data and feedback.

From there the steps differ only in direction. Rafael toggles the feedback switch off to stop his members from sending the ratings. Ingrid toggles the switch on so that her members are allowed to submit them.